**Adding to a Claude Code managed policy without overwriting another team's entries**

Two teams can each contribute deny rules or allowed domains to a Claude Code file-based policy and keep both sets. Entries from both files accumulate, and repeated entries appear once, because list keys such as `permissions.deny` and `sandbox.network.allowedDomains` are combined across `managed-settings.json` and `managed-settings.d/`. Likewise, one file can add a variable while another file's different variables remain, since nested blocks like `env` and `sandbox` are merged one key at a time. Inside such a block the usual rules apply again: a single value is replaced by the later file, and a list is combined.